**Telling employees what is changing and when, ahead of SSO**

Employees should know in advance that a migration is coming and when it will take place. That matters for a Claude or Claude Console organization because enabling single sign-on (SSO) can change how people with existing accounts on the verified company domain log in. The recommended practice is to announce the move to everyone on staff and attach a clear timeline to it, and to do both before SSO is implemented.